**Q: Finance wants every line item for Claude Sonnet 4.6 on one sheet. What goes on it?**

These are the Claude Sonnet 4.6 rates, each per million tokens (MTok):

| Item | Price |
| :--- | :--- |
| Input | $3 |
| Output | $15 |
| Cache write, 5-minute | $3.75 |
| Cache write, 1-hour | $6 |
| Cache read | $0.30 |

The three cache rows are prompt caching charges. Both kinds of write cost more than plain input, while a read on this model costs a tenth of it. Add one more line for the Batch API, which takes 50% off input and output, bringing them to $1.50 and $7.50 per MTok. The $0.30 cache read is specific to Sonnet 4.6, so don't copy it onto sheets for other models.